**Questions and Answers on the Aiera Plugin's Tools**

*How many tools does the Aiera plugin offer?*
Its listing in the Claude marketplace shows 18. Counted by subject, two concern indexes, one sectors, three events, two equities, two filings, two watchlists, four company documents and two Third Bridge events.

*Which subject has the most tools?*
Company documents do, when Third Bridge events are counted apart from other events. The four tools are `find_company_docs`, `get_company_doc`, `get_company_doc_categories` and `get_company_doc_keywords`.

*What does the plugin have for indexes and sectors?*
Three tools cover them. The names `get_available_indexes` and `get_index_constituents` belong to indexes, and `get_sectors_and_subsectors` is the one tool for sectors. They are the first three entries in the plugin's tool list.

*Does Anthropic decide which tools the plugin includes?*
No. According to the marketplace listing, Anthropic "does not control which tools developers make available."

*Can Anthropic confirm that the tools work and will stay the same?*
The listing says that it cannot. Anthropic is unable to verify that developers' tools will work as intended, and it is equally unable to verify that they won't change. A tool name such as `get_company_doc_keywords`, like the total of 18, describes what the Aiera listing shows.

*What are users asked to do about this?*
The instruction on the Aiera page is to use plugins only from developers that the user trusts.